**Stateful versus single-turn workflows with code-driven tool calls**

Whether a request needs to refer to an earlier code execution container depends on the shape of the workflow. An agent loop that makes several Claude API requests for one task is stateful, and its later requests should point back to the container already in use. A single-turn workflow can skip this step. In Programmatic Tool Calling (PTC), where Claude writes code that invokes tools and requests use the beta messages API, the value that gets passed back is the container ID, which the Claude Cookbook's Python tutorial (November 24, 2025) stores as `container_id`.